**An undecided server hands the call to you**

Under the `auto` permission policy in Claude Managed Agents, which is in beta, the server sometimes cannot determine whether to allow or deny a tool call. Such a call is held until you approve or reject it, just as any call governed by `always_ask` is held. Your application learns about the held call from the event stream, through whichever of `agent.tool_use`, `agent.mcp_tool_use` or `agent.custom_tool_use` describes it. The outcome recorded for both situations is `ask`.